**We have our own migration templates and methods built up over years. Can Tessera AI's agents follow those, and are we sharing an instance with other customers?**

Yes to the first question and no to the second. Tessera AI, a product powered by Claude and listed on the Claude Marketplace, lets a customer bring its own playbook. The customer's templates and best practices guide every agent on the platform. Those agents run in an instance isolated to that company. The listing puts it this way: "Your templates and best practices guide every agent, in an instance isolated to your company."